# Worked example: reading an action log entry in the email-agent demo

A user of the email-agent demo (a TypeScript project in anthropics/claude-agent-sdk-demos) clicked a chat button to send a payment reminder and wants to confirm that it went out. That button is an *action instance*: a reusable action template that the agent filled with concrete parameters. The demo's Actions Specification (v2) logs every action execution to `.logs/actions/{date}.jsonl`, a set of JSONL files under `agent/custom_scripts/.logs/actions/` kept for audit trail and debugging. An entry for a successful run looks like this:

```json
{
  "timestamp": "2025-01-06T10:30:45.123Z",
  "instanceId": "act_abc123",
  "templateId": "send_email",
  "sessionId": "session_xyz",
  "params": {
    "to": "vendor@acme.com",
    "subject": "Payment Reminder",
    "body": "..."
  },
  "result": {
    "success": true,
    "message": "Email sent successfully",
    "data": { "messageId": "msg_456" }
  },
  "duration": 1250,
  "error": null
}
```

Three IDs place the run: `instanceId` for the instance, `templateId` for its template and `sessionId` for the session. Under `params`, the log holds the action's inputs, here the email's `to`, `subject` and `body`. The outcome is in `result`, with `success`, `message` and `data`. The remaining fields are `timestamp`, `duration` and `error`, which is `null` in this successful run. Here `success` is `true` and `data` carries `messageId` `msg_456`, so the reminder was sent.

Had the template's handler function thrown, the surrounding try/catch would have turned the exception into a failed result:

```typescript
try {
  result = await handler(params, context);
} catch (error) {
  return {
    success: false,
    message: `Action failed: ${error.message}`
  };
}
```